**Q: RevOps here. Which activity types does the Common Room call-prep skill use for post-call logging?**

The call-prep skill in the Common Room plugin proposes an activity per external attendee, created with `commonroom_create_object` once the seller approves. The mapping is:

| What happened | Activity type |
|---|---|
| Demo | `UserInputAttendedDemoAdded` |
| Other meeting | `UserInputAttendedMeetingAdded` |
| Next meeting booked | `UserInputBookedMeetingAdded` |
| Product feedback | `UserInputProvidedProductFeedbackAdded` |
| Feature request | `UserInputSubmittedFeatureRequestAdded` |

The body of each activity is one or two sentences taken from the material the call is logged from, whether that is a transcript or call analysis, call recording activity or the seller's notes. The `occurredAt` value is set to the meeting time.